A not-eligible end customer of an Enterprise Frontier Safeguards (EFS) platform on Amazon Bedrock has its data kept in Amazon's storage, and Amazon is the reviewer of its Safety Cases. The platform here is the company that serves Claude to that customer through Bedrock. The choice between a platform-held and a customer-held S3 bucket and KMS key is made only for end customers who are eligible.